A tax preparation company wants its filing-season plugin out of staff's hands until January. Deleting it and re-uploading later would destroy every stored version for good.

Installation settings in the Claude Enterprise Plugins API offer a reversible route for organization-owned plugins. They control who can use a plugin, either organization-wide or per group.

1. Set the organization-wide installation setting to `not_available`.
2. List the settings with `GET /v1/organizations/plugins/{plugin_id}/installation_settings`. Remove every group setting it shows, or set each to `not_available`.

The second step matters because a group's setting overrides the organization-wide value for that group's members. Settings are written with `POST` and removed with `DELETE` on `/v1/organizations/plugins/{plugin_id}/installation_settings/{target}`, using the `write:plugins` scope. Send these writes one after another, not in parallel.